# Worked Example: A Team Plan Sets Up Claude SSO with Microsoft Entra ID

Priya holds the Owner role on her company's Claude Team plan and wants colleagues to use single sign-on (SSO) through Microsoft Entra ID. Her role is sufficient on the Claude side, since Team and Enterprise plans require Owner or Primary Owner (a Console organization would require Admin). She has no admin rights in Entra, so she works with Marco, an Application Administrator. The Global Administrator role would also qualify.

Priya first confirms that the company's domain is verified in Claude's Identity and access settings, because that is a prerequisite. She then starts the WorkOS setup flow, which supplies the configuration values.

Marco opens the Entra Admin Center, goes to **Enterprise applications → New application**, and searches the gallery for "Claude". In his case it isn't available, so he picks **Create your own application**, names it "Claude", selects **Integrate any other application you don't find in the gallery**, and clicks "Create."

In the new application, Marco clicks **Single sign-on → SAML** and completes **Basic SAML Configuration**:

| Field | Value |
|---|---|
| Identifier (Entity ID) | From the WorkOS setup flow |
| Reply URL (ACS URL) | From the WorkOS setup flow |
| Sign-on URL | https://claude.ai/login |

After the rest of the SAML configuration is finished, Marco asks about SCIM provisioning. Priya explains that they will skip it. SCIM is limited to Enterprise plans and eligible Console organizations, and it needs an Entra ID P1 or P2 license. Their Team plan can use JIT (just-in-time) provisioning instead.